Among the tools of the Webex Suite MCP, listed in the Claude marketplace as Webex for Claude, are several for Webex messages and spaces:

```
webex-get-message
webex-search-messages
webex-get-space
webex-search-spaces
webex-manage-space
webex-manage-membership
```

The listing says that users in Claude can search across all their spaces and messages, read or send messages, and create and manage spaces.